# Scenario: Two Merged Teams Compare Their Claude Opus 4.5 Setups

After a merger, two engineering teams put their configuration files side by side. Both believed that they ran Claude Opus 4.5, yet the model IDs disagreed.

The first team had two services on Google Cloud. One named `claude-opus-4-5@20251101` and the other named `claude-opus-4-5-20251101`. Neither was a typo. Claude Models on Google Cloud comes in two offerings: the Google managed one joins the date with `@`, and the Anthropic managed one joins it with a hyphen, exactly as the Claude API's model ID does.

The second team's files showed only `claude-opus-4-5`, in a Microsoft Foundry service and again in a Claude Platform on AWS service. Both of those platforms list Claude Opus 4.5 under that undated string. All four services were therefore naming the same model correctly for their platforms.

Agreeing on the model raised a more useful question, which was whether to standardize on it. The teams decided against that for two reasons.

First, Claude Opus 4.5 is deprecated, a status under which a model keeps working but is no longer recommended. Claude Opus 5.6, the current Opus model, is the replacement that Anthropic recommends.

Second, the merged product was meant to read larger document sets and write longer reports. Claude Opus 4.5 offers a 200K-token context window, about 150k words, and up to 64K output tokens on the synchronous Messages API. Each current model (Claude Fable 5.2, Claude Opus 5.6, Claude Sonnet 5.6 and Claude Haiku 5.5) offers 1M tokens of context and 128K of synchronous output, which is five times the context and double the output.